One log line can report any of the Claude TypeScript SDK's exception classes, whether the cause was a bad request, an invalid key or rate limiting. It prints the status first and the message second:

```typescript
if (error instanceof Anthropic.APIError) {
  console.error(`API error ${error.status}:`, error.message);
}
```

This check goes inside a `catch (error)` block around a Claude API call. It works for all of the classes because they inherit from a common parent that has a typed `status` field, and that parent is `Anthropic.APIError`.